A veterinary-clinic software vendor builds an agent that turns appointment notes into follow-up plans with help from two stored helper agents. The developer copies the team settings from a colleague's project, and Amazon Bedrock won't take them.

In Claude Managed Agents (beta), delegation is set through the agent's top-level `multiagent` field, which has two types. The platform decides which one is accepted. Amazon Bedrock takes only the older `coordinator` type, and advisor models are not available there:

```python
multiagent={"type": "coordinator", "agents": [note_reader.id, plan_writer.id]}
```

On other platforms the type is `multiagent_20261001`, which needs the `managed-agents-2026-04-01` beta header. The Python SDK sets that header automatically on `client.beta.agents.*` and `client.beta.sessions.*` calls. When the API rejects the type, the code should surface the error and leave the beta headers it sends unchanged.